Low exposure is the correct finding when an integration's production traffic on the Claude API truly carries little thinking and a preserved-thinking test shows no breaks. Preserved thinking, found on models such as Claude Sonnet 5.5 and Claude Fable 5.2, checks only the `thinking` blocks that requests replay. With few blocks in play, the absence of breaks shows how seldom the check is triggered. State that in the report, and do not describe it as the harness, the request-building code, having passed.